**We never configured any timeout on `Anthropic::Client` in our Ruby service. Could a non-streaming Claude request hang forever?**

No. The Anthropic Ruby SDK applies a default: non-streaming requests time out after 10 minutes. The exception raised on a timeout is `Anthropic::Errors::APITimeoutError`.

```ruby
anthropic = Anthropic::Client.new

begin
  anthropic.messages.create(
    max_tokens: 1024,
    messages: [{role: "user", content: "Hello, Claude"}],
    model: :"claude-opus-5-6"
  )
rescue Anthropic::Errors::APITimeoutError => e
  puts(e.cause)
end
```

Keep retries in mind when you plan for the wait. Requests that time out are retried by default, and `max_retries` defaults to 2. The `timeout` option changes the limit, and `max_retries: 0` turns the retries off.